**One file viewer, many kinds of file**

A biology lab's research assistant runs on the TypeScript Agent SDK and opens notes, microscope photos, notebooks and papers. Diego wrote a side panel that prints the contents of whatever Claude opened. It works for notes and breaks on photos.

The `Read` tool returns a `FileReadOutput`, a union whose shape suits the file type and is discriminated on the `type` field. `"text"` carries `content` with `numLines`, `startLine` and `totalLines`. `"image"` carries base64 data for a JPEG, PNG, GIF or WebP. `"notebook"` carries `cells`, `"pdf"` carries base64 data, and `"parts"` carries a `count` and an `outputDir`. Diego switches on `type` before touching `file`.

```typescript
import type { FileReadOutput } from "@anthropic-ai/claude-agent-sdk/sdk-tools";

function preview(out: FileReadOutput) {
  switch (out.type) {
    case "text": return out.file.content;
    case "image": return out.file.base64;
    case "notebook": return out.file.cells;
    case "pdf": return out.file.base64;
    case "parts": return `${out.file.count} in ${out.file.outputDir}`;
  }
}
```